The prompt improver, example management and ideal outputs were available to all users in the Anthropic Console when Anthropic announced them on October 14, 2024. The prompt improver has Claude refine existing prompts, example management organizes examples in the Workbench, and ideal outputs refers to an optional column in the Evaluations tab that helps with grading model outputs.